**Enterprise plans and the Claude apps gateway in Claude Code 2.1.354**

On Enterprise plans, Claude Code 2.1.354 left Opus 5.6 and Sonnet 5.6 off at first, with an admin able to turn them on. Once on, `opus`, `sonnet` and saved 5.5 picks use them, while the default stayed on Opus 5.5 for the time being. The Claude apps gateway stayed on the 5.5 models in that release. Its `auto_include_builtin_models` option leaves out Opus 5.6 and Sonnet 5.6, and the two are refused until an admin lists them under `models`.